**We're about to offer zero data retention to our end customers on Amazon Bedrock. Is there anything I should raise with Anthropic before touching AWS?**

Yes, talk to your Anthropic account team first. Give them the list of AWS accounts you intend to use for end-customer zero data retention (ZDR), and say which of those accounts serve Claude Fable. For any account that does serve Claude Fable, hold off on opting it in until the team has replied.

Two questions belong in the same conversation. Ask whether your company can offer ZDR to its end customers at all, and ask whether any terms you accepted in the past already cover this.